**`server-side-fallback-*`: only two suffixes are valid**

The `server-side-fallback-` prefix names the Claude API beta behind the `fallbacks` parameter, which retries a refused request on another model. Exactly two dates may follow it: `2026-06-01` and `2026-07-01`. Any other value with that prefix is answered with a 400 error. The array form of `fallbacks` accepts either date, while `fallbacks: "default"` needs the July one. In Python, the value is an entry in `betas`:

```python
betas=["server-side-fallback-2026-06-01"]  # array form only
betas=["server-side-fallback-2026-07-01"]  # array or scalar form
```